To see Skills API requests in an audit when Claude runs through a cloud platform, the provider's logging must be switched on. With Claude Models on Google Cloud (Anthropic managed), that means Data Access logs in Cloud Audit Logs. There is a gap on Google Cloud: Agent Skills actions in the Claude Console may not appear in those logs, so the Compliance API should be turned on and its Activity Feed consulted for them. With Claude Platform on AWS, the logs to enable are AWS CloudTrail data events.